**Decision guide: has this report been built before?**

The report-builder skill, part of Anthropic's small-business plugin (GitHub repository anthropics/knowledge-work-plugins), gives Claude a sequence of checks to run when a business owner asks for a report. The skill's file of stored report definitions, `saved_reports.md`, is to be read before Claude asks anything, since interviewing an owner again about a report defined last month is described as "the fastest way to make this skill feel broken."

**1. Where might a definition be?** Claude is told to look in three places, in this order:

1. `saved_reports.md`, in the skill's `reference` folder
2. `report-definitions.md`, in the working directory
3. anything the owner attached

**2. What does the request mean?** Owners rarely use a report's exact name, so the skill has Claude match on intent. A report's cadence is how often it runs.

| Owner says | Match to |
|---|---|
| "run the weekly one" | The only report with weekly cadence, or ask which if several |
| "same as last time" | Most recently run report |
| "the Monday numbers" | Report whose cadence is Monday |
| "my sales report" | Report whose primary metric is sales |

**3. How many saved reports fit?**

- **Two or more plausibly fit.** Claude is to list the candidates by name and ask which one is meant. The skill limits this to one short question and rules out a re-interview.
- **None fits.** The request is handled as a new report, and Claude goes to Step 2 of the skill's workflow.